`error.details.error_code` is the field in the response body that names the specific reason a request to Claude Tag's Create Bundle Credential endpoint failed. That beta endpoint, `POST /v1/organizations/claude_tag/bundles/{bundle_id}/credentials`, adds a credential (a secret for an outside service) to a Bundle. Values such as `credential_limit_exceeded` and `credential_already_exists` appear in this field. The endpoint's own codes are not the only possible failures, because it can also return the general HTTP errors of the Claude API.